**JWT exchange rejected during Claude Platform MCP tunnel setup, Helm chart. Checklist?**

The setup component trades an OIDC JWT through your federation rule for Tunnels API access, so the failure modes match any Workload Identity Federation exchange. Check these five: subject, audience, issuer, JWKS and lifetime.

Audience has a catch particular to MCP tunnels (in research preview on Claude Platform). The chart's default audience is `api.anthropic.com`, with no scheme in front. A rule whose audience is `https://api.anthropic.com` won't match that default, so set the chart value `api.wif.audience` to `https://api.anthropic.com`.

A `403` that arrives after a successful exchange is a separate problem: the rule lacks the `workspace:manage_tunnels` scope, or its service account isn't in the tunnel's workspace.